# Code review: Windows registry values for a Claude Desktop policy

**Change:** roll out the Claude Desktop policy to Windows computers that run Cowork (local mode), local Cowork sessions in Claude Desktop, under the HIPAA configuration. The author also proposes adding `otlpEndpoint` and `allowedEgressHosts` later.

Submitted draft, which has a defect in its last line:

```reg
[HKEY_LOCAL_MACHINE\SOFTWARE\Policies\Claude]
"forceLoginOrgUUID"="xxxxxxxx-xxxx-xxxx-xxxx-xxxxxxxxxxxx"
"isLocalDevMcpEnabled"="false"
"isDesktopExtensionEnabled"="false"
"otlpContentCapture"=""
```

**Location and types: approved.** `HKLM\SOFTWARE\Policies\Claude` is the right place, and string values match Anthropic's sample.

**`otlpContentCapture`: blocking.** Claude Desktop treats an empty string as though the key had never been set. Cowork monitoring sends events to the OpenTelemetry collector that the organization sets up, and with the key unset those events can include prompt text, model responses and tool inputs. Write the two characters `[]`, which limits the events to metadata.

**`forceLoginOrgUUID`: check before deploying.** The placeholder must become the real organization ID. A value that Claude Desktop can't read as an organization ID locks everyone out of the app on that computer, and members see "Sign-in is blocked by this device’s configuration".

**Proposed keys: drop them.** `otlpEndpoint` and `allowedEgressHosts` appear in the Claude Desktop configuration reference, but they apply only to third-party deployments of Claude Desktop.

Corrected file, matching the sample, with the ID still to be filled in:

```reg
Windows Registry Editor Version 5.00

[HKEY_LOCAL_MACHINE\SOFTWARE\Policies\Claude]
"forceLoginOrgUUID"="xxxxxxxx-xxxx-xxxx-xxxx-xxxxxxxxxxxx"
"isLocalDevMcpEnabled"="false"
"isDesktopExtensionEnabled"="false"
"otlpContentCapture"="[]"
```